**How the Blackbaud integration in Claude gets its data**

The Blackbaud integration in Claude links Claude to Raiser's Edge NXT fundraising data, and it relies on Claude's ability to use remote connectors. It provides real-time data: when a user asks about a donor, a gift or an event, the Blackbaud connector fetches current information directly from Raiser's Edge NXT.